A bakery owner has been using Claude to draft captions for her shop's accounts, and now she wants it to make the visuals too: a slide deck for a wholesale pitch, a few ads, and some posts with movement in them. She looks through the Claude marketplace for something that handles design and finds the entry titled "Moda - Slides and Designs." It sits at claude.com/marketplace/plugins/moda and carries the tagline "Fully editable PowerPoints, Meta ads, motion graphics & social." That one line names all of her needs: presentations, advertising for Meta, animated graphics, and social content. The plugin's page has an "Add to Claude" button, which is how she brings Moda into Claude.